Streaming in both directions without forcing an HTTP stack on the host application is the reason the `anthropic` Ruby gem carries a transport built on Net::HTTP, a multipart writer and an SSE decoder of its own. Provider-specific work stays out of this layer. The binary event-stream format used by Bedrock, for example, is decoded in `helpers/bedrock/` through the Bedrock client's `provider_middleware`. The dependency-free, provider-agnostic layer itself is the runtime tier, `lib/anthropic/internal/**`.